**Q: How did the financial firm in Anthropic's Code Modernization Playbook work out where to split its trading system?**

A: Claude Code did the analysis. In the playbook's sample scenario for architecture transformation, an unnamed financial services firm used Claude Code to decompose its monolithic trading system into microservices. Claude Code analyzed millions of lines of code to identify natural service boundaries, and it found them around three areas: order management, risk calculation and settlement processing. The playbook presents this as a "Sample Scenario" and does not identify the firm or the Claude model version involved.